**During an outage we want to reroute Claude Fable 5.1 chats to Claude Fable 5. Must I scrub the thinking blocks first so the call isn't rejected?**

Leave them in. Claude Fable 5 can't read Claude Fable 5.1's thinking blocks, and neither can Claude Opus 5, so the Claude API omits them from that single call. As of 2026-09-03, this isn't a 400 in either `prefix_mismatch_behavior` mode, `"error"` or `"drop_block"`.

The dropped tokens aren't billed, and your `messages` array is never edited, so the blocks remain in your history. What you lose is the earlier reasoning for that request: the fallback model answers without it. With the history intact, Claude Fable 5.1 reads those blocks again once traffic returns to it.